A team whose organization is a Claude Platform (Claude Console) organization may want to cap each member's spending through code and come across endpoints under `/v1/organizations/spend_limits`. Those endpoints are closed to that team. They belong to the Spend Limits API, which Anthropic offers exclusively to Claude Enterprise organizations, so the organization has to be on an Enterprise plan before any of these calls can be used.